**Three events for streamed tool calls**

`content_block_start`, `content_block_delta` and `content_block_stop` are the event types used to follow a tool call in the Claude Agent SDK when partial messages are enabled. `content_block_start` signals that the tool begins. `content_block_delta` events whose delta type is `input_json_delta` carry chunks of the tool's input. `content_block_stop` marks the tool call as complete. If the stream is cut off while a tool call's block is open, that last event doesn't arrive for it.